A support engineer named Amara has the address of a refund-handling playbook on her company's Model Context Protocol (MCP) server. When her host asks the server what it offers, the playbook is missing from the answer, and she assumes it was deleted.

Its absence proves nothing yet. Under the MCP Skills Extension proposal (SEP-2640, created 2026-04-23), such a playbook is a skill, a directory of agent workflow instructions identified by URI. Servers with large, generated or otherwise unenumerable catalogs may return an incomplete `skills/list` result. The method for her situation is `skills/get`, which returns the entry for one skill given its URI, and this covers skills that the listing never shows. Every server that declares the extension implements `skills/get`, so Amara's host can use it to look up the playbook from the URI she holds.